Following a tutorial on adding workflows to Claude, a bookkeeper can't find the section it shows. Her brother, on his employer's account, sees the entries but they are greyed out. Both symptoms can have the same cause. The entries are skills, and skills need Claude's code execution environment to function, so code execution may be disabled.

Where to fix it depends on the plan. On Free, Pro, Max, and Ultra, the bookkeeper enables code execution herself in Settings > Capabilities and then returns to her skills. On Team and Enterprise, the control lives in Organization settings > Plugins & skills, in the "Policy" tab, and it may be off for the whole organization, so her brother should check with his organization's owner.